# How to parse a generated test case from Claude's response in Python

The Claude Cookbook recipe "Generate synthetic test data for your prompt template" (published August 16, 2024) asks Claude, through the Claude API and the Python `anthropic` SDK, to invent values for the `{{double-brace}}` variables in a prompt template. Its helper `get_test_data` returns the response text, which holds a `<planning>` block and a `<variables>` block. Three steps turn that text into usable data.

```python
import re

# variables: the variable names found in prompt_template
result = get_test_data(prompt_template, USER_EXAMPLES, planning_text)

planning_match = re.search(r"<planning>(.*?)</planning>", result, re.DOTALL)
if planning_match and not planning_text:
    planning_text = "<planning>\n" + planning_match.group(1).strip() + "\n</planning>"

extracted_variables = {}
for var in variables:
    var_match = re.search(f"<{var}>(.*?)</{var}>", result[result.index("<variables>") :], re.DOTALL)
    if var_match:
        extracted_variables[var] = var_match.group(1).strip()

USER_EXAMPLES.append(extracted_variables)
```

**Step 1: capture the plan.** The first regular expression takes everything between `<planning>` and `</planning>`, with `re.DOTALL` letting the match span lines. The captured group leaves out the tags, so the code strips the text and wraps it in `<planning>` tags again.

**Step 2: read each variable.** Every value sits in an XML tag named after its variable, so a template variable `QUESTION` is found in `<QUESTION>...</QUESTION>`. The search covers only the text from `<variables>` onward. A value is stored, stripped of surrounding whitespace, only when its tag is found.

**Step 3: save the test case.** The result is a dictionary that maps variable names to values. Appending it to `USER_EXAMPLES` means that the next call to `get_test_data(prompt_template, USER_EXAMPLES, planning_text)` uses the earlier test cases as examples.